Step 2 of `/review-commerce-agent`, a commerce-builder plugin command in anthropics/commerce-agents, writes its map of the user's agent into the project's `CLAUDE.md` under this heading:

```
## Commerce agent decision record
```

The fields match those `/scaffold-commerce-agent` writes, among them role, language, systems behind each backend method, identity and credentials, sessions, checkout handoff (shopping), approval surface and `require_host_approval` (merchant), flows covered, and memory. Two other commands, `/add-commerce-flow` and `/author-commerce-evals`, read this record. It must hold the auth mechanism and never a credential.